**Troubleshooting: computed Claude API cost looks wrong**

These entries apply when you calculate request cost yourself from the `usage` object in Claude API responses.

**The total is too low after turning on the advisor tool or compaction.** The advisor tool is a beta feature that lets the model running the loop consult another model. With it or with compaction enabled, the top-level totals in `usage` omit some tokens, which appear only in `usage.iterations`. Sum over `usage.iterations` instead. Entries of the `advisor_message` kind must be priced at the advisor model's rates.

**An agent loop costs more than expected.** Compare `cache_read_input_tokens` with the sum of `input_tokens` and `cache_creation_input_tokens`. In an agent loop, cache reads should account for most of the input. When the read count is small by comparison, confirm that prompt caching is engaged and that the prefix is unchanged from one request to the next.

**Claude Haiku 5.5 estimates are off for some requests.** One fixed set of prices is not sufficient for this model. Look up the long context pricing rates that match each request's prompt length, and include both cache reads and cache writes when you determine that length.

**Some fast requests are underpriced.** Inspect `usage.speed`. A value of `"fast"` means the request ran in fast mode, available on Claude Fable 5.2 and Claude Opus 5.5, and the fast mode rates apply in place of the standard ones.

**Requests that write to the cache are miscounted.** Cache writes come in two durations. The 5-minute kind costs 1.25x the input price and the 1-hour kind costs 2x, so they need separate terms. Cache reads need a third term that uses the price for the specific model.